A managing partner intends to share installed skills with every lawyer in her office and wonders whether that changes what she can install. In the `legal-builder-hub` plugin (anthropics/claude-for-legal), it does. The `cold-start-interview` skill asks for a deployment context, meaning how the skills will be used: just for oneself (Personal), shared across the firm (Firm-internal), or embedded in a product or service shipped to others (Product-embedding).

The answer is recorded in the profile under `## Sources I trust` in this form:

```
Deployment context: [personal | firm-internal | product-embedding]
```

Hers is `firm-internal`. The answer sets her license defaults by seeding the `licenses:` list in `allowlist.yaml`. That list has a direct effect, because `/legal-builder-hub:skill-installer` refuses to fetch any skill under a license that is not on it.